# Decision guide: credentials in a Claude Code cloud environment

Every Claude Code cloud session runs in a cloud environment, which can hold environment variables, network secrets and a setup script. Where a credential goes depends on what kind it is.

**Is it an API key or token for a service Claude calls, and can the agent proxy attach it?**
In an Anthropic-hosted environment, store it as a network secret. You add the key once on the environment and list the hosts it is for, and the agent proxy attaches it to requests for those hosts.

**Is it a key the agent proxy can't attach?**
It stays in an environment variable. Bear in mind who can see it: anyone who uses the environment can read its environment variables.

**Were you going to paste it into the setup script or the variables field for convenience?**
Don't. Both are readable by everyone using the environment, and the dialog's note under **Environment variables** warns against putting secrets there. In an Anthropic-hosted environment, a key the proxy can attach belongs in a network secret.

**Does it depend on an interactive login, such as AWS SSO?**
Interactive authentication is not supported. SSO needs a browser-based login, and that login can't run in a cloud session.

**Is it a proxy or TLS setting for the session's API connection?**
Variables such as `NODE_EXTRA_CA_CERTS` and the mTLS client certificate variables, set in the `env` block of the repo's `.claude/settings.json`, are ignored in an Anthropic-hosted environment. The hosting environment manages that connection.